Marketing copy can sit in a local file, a Notion page, a shared doc or a published web page, and sometimes there are several pieces to check at once. A file path, a knowledge base reference, a URL to a published page, text pasted straight into the conversation and multiple pieces for batch review are all valid inputs to `brand-review`, the brand-checking skill in the Marketing plugin from Anthropic's anthropics/knowledge-work-plugins repository.